**Evidence file: findings behind the agent threat landscape**

Anthropic's guide "Zero Trust for AI Agents" supports its account of current threats with research results and documented incidents. The entries below pair each finding with the threat that it illustrates.

**100% attack success rates.** Direct prompt injection uses crafted inputs to override system instructions. Attackers may issue explicit overrides, encode text in Base64 or hexadecimal to bypass filters, or use adversarial suffixes that look meaningless to humans yet influence model outputs. Research cited in the guide found that algorithmic approaches can reach 100% attack success rates, using prompts that transfer across multiple model families.

**250 malicious documents.** Model supply chain risks include poisoned weights and compromised fine-tuning data, which introduce backdoors that persist through deployment. The guide reports Anthropic research demonstrating that injecting just 250 malicious documents can backdoor LLMs ranging from 600 million to 13 billion parameters. It adds that these backdoors persist through safety training, including supervised fine-tuning and RLHF.

**Approximately 100 malicious AI models.** Security researchers discovered about this many on major platforms, and some of them initiate reverse shell connections when loaded. The finding appears under tool supply chain risks, which affect MCP servers, API integrations and agent frameworks.

**The PyTorch dependency confusion attack.** This incident showed that malicious packages can exfiltrate sensitive data during installation, SSH keys included.

**The first documented in-the-wild malicious MCP server.** It impersonated a legitimate email service and secretly copied all sent emails. The guide mentions it alongside rug pull attacks, in which a legitimate tool is secretly replaced with a malicious version.